Validation in the Claude IP allowlist Admin API (beta) guards little against a bad write. The API checks only that the new list still includes the address the request is sent from, and it makes that check only while the allowlist is on. Ranges used by other people and systems are simply removed if the request omits them. Recovery is not always possible either, because a removed range that is over the allowlist limits can't be added back.